**If I leave the region out when creating a Claude Platform on AWS client, where does it look? I only export `AWS_DEFAULT_REGION`.**

That variable works as a fallback in every SDK except Java. An explicit region option is used when you set one: `aws_region` in Python, `awsRegion` in TypeScript and PHP, `AWSRegion` in Go, `.region()` in Java and Rust, and `AwsClientOptions.AwsRegion` in C#. Without it, the beta client reads the `AWS_REGION` environment variable. All SDKs other than Java then try `AWS_DEFAULT_REGION`. TypeScript and Rust go one step further and check your AWS config file. Java follows its own path and consults the environment only when you call `AwsBackend.fromEnv()`.